**A policy that checks for a value Anthropic's calls don't send**

On Claude Platform on AWS, calls from Anthropic to your customer-managed encryption key (CMEK) carry the source ARN and no source account. This decides which source conditions the key policy should contain. The one based on the ARN, `aws:SourceArn`, is kept. The one based on the account makes the attach fail and has to be deleted from each of the two service principal statements; its name is `aws:SourceAccount`.